Lena, a data analyst who uses a screen reader, opens one terminal in the morning and starts and quits Claude Code in it a dozen times as she moves between scripts. She has been retyping `claude --ax-screen-reader` on every launch, and when she forgets, the animated interface comes back.

An environment variable removes the repetition. Claude Code's screen reader mode, which prints plain, sequential, labeled text, applies to every session in a terminal once this variable is set:

```
CLAUDE_AX_SCREEN_READER=1
```

The mode requires Claude Code version 2.1.181 or later. Lena should take care with the name, because `CLAUDE_CODE_ACCESSIBILITY=1` looks similar but only keeps the cursor visible for screen magnifiers and leaves screen reader mode off.